**Choosing between cache hits and less retained thinking**

For maximum cache hits in a Claude API conversation with extended thinking enabled, every thinking block can be preserved by setting `"keep": "all"`. To hold on to nothing but the latest turn's thinking, the setting is `"keep": {"type": "thinking_turns", "value": 1}`. Neither choice needs a trigger, since what gets cleared is based on that value. Both settings belong to `clear_thinking_20251015`, a context editing strategy placed in the `edits` list of `context_management`, which was in beta in the May 22, 2025 Claude Cookbook tutorial for Claude Sonnet 4.6.

```python
context_management={"edits": [
    {"type": "clear_thinking_20251015", "keep": "all"}
]}
```